**The `headers` field for remote MCP authentication (Claude Agent SDK)**

`headers` carries authentication for HTTP and SSE MCP (Model Context Protocol) servers, the remote kinds that the Claude Agent SDK reaches by URL. You place it directly in the server's configuration. This TypeScript example sends a bearer token to a server named `secure-api` and permits all of its tools:

```typescript
const options = {
  mcpServers: {
    "secure-api": {
      type: "http",
      url: "https://api.example.com/mcp",
      headers: {
        Authorization: `Bearer ${process.env.API_TOKEN}`
      }
    }
  },
  allowedTools: ["mcp__secure-api__*"]
};
```